**`agent_ids[]`, `deployment_ids[]` and `environment_ids[]`**

`agent_ids[]`, `deployment_ids[]` and `environment_ids[]` are the Claude Managed Agents filters on the Claude API's beta Get Cost By Dimension endpoint, `GET /v1/organizations/analytics/cost`. `agent_ids[]` keeps usage from sessions of specific agents. `deployment_ids[]` keeps usage from sessions that specific deployments started. `environment_ids[]` keeps usage from sessions that ran in specific environments. The matching breakouts are `group_by[]=agent_id`, `group_by[]=deployment_id` and `group_by[]=environment_id`.